A hotel-booking agent on Claude Managed Agents needs room availability from a partner service that embeds its secret in the URL path. Vaults, the Managed Agents credential store, never substitute secrets into URL paths. The developer considers standing up a public relay server that adds the secret for the agent.

When vault credentials don't fit, register a custom tool, which is a tool your own application runs. No public endpoint is exposed, because the exchange uses the session's authenticated event stream:

1. The agent emits an `agent.custom_tool_use` event.
2. Your orchestrator, the application driving the session, reads `evaluated_permission` and continues if the call is allowed.
3. The orchestrator already holds the credential, so it calls the partner service itself.
4. It returns the answer as `user.custom_tool_result` over the same stream.

The sandbox, where the agent's code runs, never sees the secret.